Personal keys and service account keys, which can be created in the Claude Console, let admins track usage per account. This follows from how the keys operate: a personal key acts as a specific user and a service account key acts as a specific service account, so the usage of each key corresponds to one account.